A household budget followed from income through to spending is a case where a person wants to see where amounts originate and where they end up. Requests like this, whether they ask for a Sankey diagram or for a flow chart of amounts, are what one component of Pagespool's Sankey Diagram Maker plugin is described as being for. That component is named sankey-diagram-maker.